Who renews the Claude API access token on Google Cloud depends on how the workload calls the API through Workload Identity Federation. In a shell script that keeps going past the token's `expires_in` seconds, you do: set a timer and run the exchange again. In code built on an Anthropic SDK, the SDK can fetch a new Google identity token and re-exchange it ahead of expiry, provided you gave it a token provider.